The part-time finance manager at a pet-supply company has no interest in click counts. Her questions concern orders, payments, customer records and the books, and she assumes a tool that leads with ad platforms has nothing for her.

The Windsor.ai plugin for Claude reaches beyond advertising. Its Claude marketplace listing includes ecommerce, CRM (customer relationship management), finance and data-warehouse systems among the data a user can query: Shopify, Amazon Seller Central, Klaviyo, HubSpot, Salesforce, GoHighLevel, Stripe, QuickBooks and BigQuery.

If her company sells through Shopify and Amazon Seller Central, takes payments with Stripe and keeps accounts in QuickBooks, all four are on that list. Windsor.ai's listing says users ask about their sources in one chat, so she could put questions about these systems in the same conversation.